**Letting Claude Tag reach any host on chosen ports**

To let Claude Tag's requests reach any host instead of naming each one, add a domain entry of `*` and list the ports it covers. Traffic passes on those ports only, carries no credential, and is limited to the methods set on the entry, which start as read requests until changed. This wildcard setup is called allow-all egress. Claude Tag is Claude working in Slack channels for organizations on a Team or Enterprise plan.